In a newsroom archive-search tool, the periodic nudge that keeps the agent in its thorough setting has grown with every bug fix. It now repeats the rules for splitting work, checking results and asking permission.

Claude Platform's orchestration mode example keeps these reminders brief deliberately. A reminder is a mid-conversation system message (supported models and platforms only) with two jobs: flip the mode and point to the description of the Workflow tool, the tool that runs subtasks as parallel agents. The heavyweight instructions live in that description. The whole refresher in the Python example is:

```python
MODE_REFRESH = "Orchestration mode is still on. Use the Workflow tool; see its standing consent section."
```

The newsroom developer moves the accumulated rules into the tool description and trims the nudge to a line like this one.